Tenant Restrictions adds two requirements when a TLS-intercepting forward proxy serves an MCP tunnel in Claude Enterprise. First, `api.anthropic.com` remains under interception. That is true for both inspection choices, including the one that exempts the tunnel client's hostnames. Second, the organization that owns the tunnel has to appear in the Tenant Restrictions list. These two items concern only organizations that use Tenant Restrictions.